The default effort level in Claude Code sits in the middle of the range of effort settings, which control how many resources the model spends on a task. Its position is not arbitrary. It is tuned for each model to the level at which most tasks finish without overspending, and for that reason it is the right place to begin before adjusting up or down.